"My Segments" refers to the user's own segments in Common Room, and it is the default scope for queries on `Organization` records, the object type for accounts already in the workspace. The Prospector usage guide of the Common Room plugin, a partner-built plugin in anthropics/knowledge-work-plugins, tells Claude to scope such queries this way by default and counts not doing so as a common pitfall.